**Q: Checking the Claude Code key on Debian with `gpg --show-keys /etc/apt/keyrings/claude-code.asc` gives `Permission denied`. Can I ignore it, since I run apt with sudo anyway?**

No. apt reads the key as a non-root user, and this error means your system saved it so that only root can read it. Left alone, `apt update` would fail with `is not signed`. Make it readable by all users:

```bash
sudo chmod a+r /etc/apt/keyrings/claude-code.asc
```

Two other gpg errors have a different cause. `No such file or directory` or `no valid OpenPGP data found` means the download failed or returned the wrong content; confirm your network can reach `downloads.claude.ai` and rerun the download. After either fix, on Debian or Ubuntu, rerun gpg and expect only the fingerprint `31DDDE24DDFAB679F42D7BD2BAA929FF1A7ECACE`.